# Review of a Claude Code policy proposal for an Amazon Bedrock team

**Proposal**

1. Disable one model and cap effort in the Claude Enterprise admin settings.
2. Add WebFetch to `permissions.deny` in managed settings so that Claude Code cannot reach the web.
3. Leave Bash allowed, because developers need it.

**Comment on item 1: this will have no effect for this team.** Organization model restrictions, which disable individual models with server-side enforcement, and organization effort limits, which cap effort levels per role, need no deployment. They apply on a Claude Enterprise plan when members sign in through claude.ai or the Anthropic API. Sessions on Amazon Bedrock are outside their reach, as are sessions on Google Cloud's Agent Platform, Microsoft Foundry, and Claude Platform on AWS.

Please move this policy into managed settings, the organization policy that overrides local developer configuration. Use `availableModels` to restrict models and `maxEffortLevel` for the effort cap. If the team also wants a default, that key is `model`.

**Comment on items 2 and 3: together they leave the web reachable.** A deny rule on WebFetch blocks Claude's fetch tool. With Bash allowed, `curl` and `wget` can still request any URL. Permission rules and sandboxing work at different layers, so the deny rule does not replace a network limit.

Bash sandboxing can limit the hosts those commands reach, and its keys are `sandbox.enabled` and `sandbox.network.allowedDomains`. Consider adding it, but change the proposal's wording: the sandbox isn't a security boundary, so the policy should not claim that Claude Code "cannot reach the web."